Fifty bids a week in under two hours a day is a workflow mentioned by the grant-rfp-writer skill in Anthropic's Small Business plugin. The skill's opportunity-sources reference attaches a condition: that pace holds only with brutal filtering and fast qualification. The feed behind it carries mostly commodity items, in high volume and on short turnarounds, and it is DLA DIBBS, the bid board of the Defense Logistics Agency.